**Q: If five workers are each fetching enormous web pages, won't all that text pile up in the main agent's context?**

It won't. In the orchestrator pattern on Claude Managed Agents (beta `managed-agents-2026-04-01`), each worker instance researches one focused sub-question in its own session thread. The large pages that a worker reads stay in that thread and never enter any other agent's context, neither the orchestrator's nor a fellow worker's. The orchestrator, the frontier model that plans and synthesizes, receives only the distilled findings that each worker reports back. In the Claude Cookbook example from July 2, 2026, the worker's system prompt tells it to finish by calling `send_to_parent` with the answer it found and the supporting evidence, such as URLs and quotes.